**I'm writing an internal runbook that says "for any cloud account, use the Verification Portal's linking steps." Any exceptions I need to add?**

Add two, because the self-serve steps in Anthropic's Verification Portal don't cover every case.

The first concerns Azure. When your own customers use Claude through your product on Claude in Microsoft Foundry, don't link the Azure subscription yourself. Your Anthropic account team links your Foundry organization instead.

The second concerns Amazon Bedrock. When the goal is Enterprise Frontier Safeguards (EFS) or zero data retention (ZDR) on Bedrock, the link starts from AWS.

Have the runbook test for both cases at the top, since a linked cloud account can't be unlinked by the person who linked it.